A Claude Managed Agents session can seek advice partway through a turn, while the agent's work on that turn is still in progress. The developer chooses the model that gives this advice and names it in a `model` field. The consulted party is called the advisor, and it is switched on within the `multiagent` configuration by writing `advisor: {type: "enabled", model}`, where `model` stands for that chosen model.